**A week of failing checks, a single alert**

If a customer-owned storage bucket on the Claude API stays broken for a week, its webhook endpoint doesn't hear about it seven times. The check that fails prompts the notice, typically around 15 minutes afterward, and the daily checks that follow stay silent for as long as the failure continues. Even that one notice can trail the original bucket change by a day or longer, since Anthropic checks only once per day. The notice is the `external_storage.failed` event of organization webhooks, a beta feature.